An accountant at a company that pays staff partly in shares finds that accumulated profits on the forecast balance sheet differ from his own sum of last year's figure, plus profit, less dividends.

If the model follows the 3-statement-model skill's formula reference in Anthropic's anthropics/financial-services repository, his sum lacks a term. Its RE Roll-Forward check for retained earnings (RE) adds stock-based compensation (SBC):

```
RE Roll-Forward:        = Prior RE + NI + SBC - Div - BS RE  (must = 0)
DTA Tie-Out:            = NOL Schedule DTA - BS DTA      (must = 0)
```

Prior retained earnings plus net income (NI) plus SBC, minus dividends (Div), minus retained earnings on the balance sheet (BS) must equal 0. The next check, the DTA Tie-Out, concerns the deferred tax asset (DTA): the amount in the net operating loss (NOL) schedule minus the amount on the balance sheet must also equal 0.